Reliable navigation of C and C++ code at scale was the goal for an enterprise software company that Anthropic worked with, as described in the May 2026 article "How Claude Code works in large codebases." To reach it, the company acted ahead of its Claude Code rollout and installed one capability across the whole organization first: language server protocol (LSP) integrations, which let Claude resolve symbols rather than match on text.